Prompts, voices, models and first messages are among the things that go into an assistant on Vapi, the voice AI agent platform. A user who wants these set up or changed can have Claude do it, because Claude can both create new assistants and update existing ones. The tools involved include `list_assistants`, `get_assistant` and `create_assistant`, and they belong to the Vapi MCP connector in the Claude marketplace.